"Interview Answer: Routing with zoom-general" is a reference file in the partner-built Zoom plugin, which lives in the anthropics/knowledge-work-plugins GitHub repository at `partner-built/zoom-plugin/skills/general/references/interview-answer-routing.md`. The Zoom plugin is a Claude plugin for planning, building and debugging Zoom integrations. The file's opening instruction reads: "Use `zoom-general` as the triage layer, then route implementation to specialized skills." The `zoom-general` skill therefore handles a query first and sorts it, while the implementation work goes to more specific skills.